# Glossary: five terms for long Claude API conversations (TypeScript SDK)

**Stateless.** The Claude API keeps no record of earlier calls. Each `client.messages.create` request must carry the whole conversation in `messages`. If a user gave her name two turns ago and now asks "What's my name?", the request includes her introduction and the assistant's reply ahead of the new question.

**Message thread.** This is the exception to resending. With a message thread, the client does not have to transmit the full history on every request.

**Turn.** A turn is one side's contribution to the conversation. The first entry in `messages` must have the role `user`. Strict alternation is not required afterwards: neighbouring entries may share a role, and the API combines them into a single turn. The array below is valid and counts as one user turn.

```typescript
const messages: Anthropic.MessageParam[] = [
  { role: "user", content: "Here is my draft title." },
  { role: "user", content: "Please suggest a shorter one." },
];
```

**Compaction.** This beta feature is meant for conversations whose context grows large. It summarizes earlier context on the server, automatically, and works on Fable / Mythos 5/5.1/5.2, Opus 4.6+ and Sonnet 4.6+. Its visible result is a `compaction` block in the response, and the client is responsible for including that block in subsequent requests.

**Compaction trigger.** The trigger is the threshold at which summarization begins. It is counted in input tokens, and its default is 150K. For requests that have compaction enabled, the summary is produced when input reaches the trigger, with no separate call from the application.